**Q: New to plugins here. I put one in my skills folder and Claude Code says "Not loaded". What does that mean?**

A plugin with the same manifest name outranked it. In a terminal session, a skills-directory plugin (one under `~/.claude/skills/` or `.claude/skills/`) ranks below session-only plugins and installed marketplace plugins. If a session-only plugin replaced it, the `/plugin` **Errors** tab shows:

```
Not loaded — the name "<name>" is already taken by a session-only plugin (--plugin-dir / --plugin-url), which takes precedence
```

If an installed marketplace plugin replaced it, you get the same `Not loaded` row, naming the installed plugin instead. Read the row to see which plugin holds the name.